**Q: Sanity check: if I add the built-in toolset to a Claude Managed Agents agent and configure nothing, bash runs with no approval step?**

A: That's right. The entry `{"type": "agent_toolset_20260401"}` gives the agent all 8 built-in tools under the `always_allow` permission policy: `bash`, `read`, `write`, `edit`, `glob`, `grep`, `web_fetch` and `web_search`. You change this with `default_config`, which sets the baseline, and `configs`, which holds per-tool settings. This entry gates `bash` behind approval while the rest stay allowed:

```json
{"type": "agent_toolset_20260401",
 "default_config": {"permission_policy": {"type": "always_allow"}},
 "configs": [{"name": "bash", "permission_policy": {"type": "always_ask"}}]}
```

To turn a tool off entirely, use `configs:[{"name":"web_fetch","enabled":false}]`.